**Q: Our frontend is Vue with ordinary CSS. I figured Subframe designs only turn into React and Tailwind, so is it no use to us?**

That belief is mistaken, and your setup is one that Subframe names. According to its listing in the Claude marketplace, a coding agent can implement Subframe designs in your codebase in any frontend stack, including React, Vue or plain HTML. Styling can be done with Tailwind or with CSS. React with Tailwind is one possible combination, and Vue with CSS is another. The implementation step is done by the coding agent, working from the design you made in Subframe.